About 170,000 tokens versus about 333,000: those were the context sizes after document reads in two runs of one follow-up task in the Claude Cookbook's March 2026 context engineering notebook. The larger run started with no notes and read eight reviews. The smaller run opened a roughly 3,000-token file left by an earlier session, which replaced four reviews of around 27,000 tokens apiece. That earlier session had saved the file to `/memories` with the client-side memory tool of the Claude API, `memory_20250818`.